**Q: Our people use Claude Desktop and Cowork through a Claude apps gateway. I'd like to tie their telemetry back to accounts in our identity provider. Is there a field for that?**

Look for `enduser.sub`. Claude Code 2.1.274 (September 17, 2026) added it to the telemetry that Claude Desktop and Cowork send through a Claude apps gateway. Its value is the IdP subject, the identifier that the identity provider (IdP) uses for the user, which gives you something to match against the provider's records.

Keep the scope in mind when you build queries on it. The addition was described for those two clients, Claude Desktop and Cowork, and for the telemetry they send by way of a Claude apps gateway.